**Code review: a Filesystem MCP server entry for Claude**

A pull request adds Filesystem, an official Model Context Protocol (MCP) reference server, to a Claude configuration. Filesystem provides secure file operations with configurable access controls. The submitted entry reads:

```json
{
  "mcpServers": {
    "filesystem": {
      "command": "npx",
      "args": ["-y", "@modelcontextprotocol/server-filesystem"]
    }
  }
}
```

**What is already right.** The structure fits what Claude's configuration expects. The server is a named entry beneath `mcpServers`, it has a `command`, and its arguments are in an `args` array. An entry may also carry an `env` object for environment variables where a server needs them, though the standard Filesystem entry has none.

**Change 1: pin the version.** The package name has no version after it. An exact version should always be specified for an MCP reference server, whether it is launched through `npx`, `uvx` or `pip`. This is an npm package, so check its npm page for the current release.

**Change 2: pass the allowed path.** The entry never says which files are allowed. That path goes in `args`, right after the pinned package name.

The revised entry:

```json
{
  "mcpServers": {
    "filesystem": {
      "command": "npx",
      "args": [
        "-y",
        "@modelcontextprotocol/server-filesystem@2.4.1",
        "/path/to/allowed/files"
      ]
    }
  }
}
```

Substitute the real path for `/path/to/allowed/files` before merging.

**Follow-up for the owner.** The `@2.4.1` pin needs updating whenever a security fix is released. It also has a limit worth recording in the pull request: the packages that `@modelcontextprotocol/server-filesystem` depends on are not covered by it.